**The Add SSH connection button and the steps after it**

The **Add SSH connection** button in Claude Desktop saves an SSH connection once you have tested it. Next comes the **Select remote folder** dialog, where you open the folder containing your code and select **Select folder**. If that dialog doesn't appear, select **Choose folder** beside the environment selector. Desktop may ask `Trust this workspace?`; select **Trust workspace** only if you trust the folder's contents. Typing a task in the prompt box and pressing **Enter** starts the Claude Code session on the remote machine.